**System prompts for environment inspection**

The system prompt is a place where developers can guide Claude to inspect its environment, that is, to observe and check the results of its actions. In an agent built with the Claude API, instructions in the system prompt can tell Claude which checks to perform on its own work. Such guidance becomes especially important for complex tasks, and video generation is one example.